Python developers install the Claude Agent SDK with pip, which fetches the latest version by default, so no version tag is needed. A second pip command displays the version that ended up installed. The agent-sdk-dev plugin's `/new-sdk-app` command uses this pair when setting up a Python project:

```bash
pip install claude-agent-sdk
pip show claude-agent-sdk
```

On PyPI the SDK is published under the name `claude-agent-sdk`.